The `event_deltas[]` query parameter, which opts a connection into Claude Managed Agents live previews (assistant text rendered while the model is generating), works on both stream endpoints. One is the session-level stream, and the other is the stream that belongs to an individual session thread:

```
GET /v1/sessions/{id}/events/stream
GET /v1/sessions/{sid}/threads/{tid}/stream
```